TELUS's GenAI Customer Support tool is a generative AI tool powered by Fuel iX, the company's proprietary AI platform. Anthropic's customer story about TELUS says the tool became the world's first to achieve ISO 31700-1 Privacy by Design certification. The story presents this as a reflection of TELUS's commitment to building AI solutions that prioritize data protection and user trust from the ground up.